The agreement between Anthropic and an organization governs use of a Claude for Work plan account, meaning a member's account on that organization's Team or Enterprise plan. A member who wants details of the agreement should contact the organization's Primary Owner, the designated person who manages members' Work accounts and all the data associated with them.